Design and Slides is a beta that Anthropic's Claude changelog announced on November 19, 2026, for Claude Desktop when it runs through a third-party provider. Organizations on Claude Desktop version 4.16336.0 or later can ask Claude to produce a design or a slide deck and then edit what it makes. The changelog entry lists the product as Claude, the feature as Design, the surface as Desktop, and the account type as API.